**Which object actually takes `cacheControl` when a Java tool returns data to Claude's tool runner?**

The inner `BetaTextBlockParam` takes it. The Java SDK's tool runner (beta) does not currently support setting `cache_control` on the outer `tool_result` block, so the prompt caching marker goes on a text block inside the result. That is why you replace `BetaToolResultBlockParam.Content.ofString()` with `ofBlocks()`, which lets you build the text block yourself:

```java
return BetaToolResultBlockParam.Content.ofBlocks(List.of(
    BetaToolResultBlockParam.Content.Block.ofText(
        BetaTextBlockParam.builder()
            .text(largeResult)
            .cacheControl(BetaCacheControlEphemeral.builder().build())
            .build())));
```

Put this return statement in the function you pass to `BetaRunnableTool.of`. The variable `largeResult` stands for the long text worth caching, such as a document your tool found.